**Computer use: Desktop app versus Claude Code CLI**

Computer use, which lets Claude open apps and control the screen, differs between the Desktop app and the Claude Code CLI. The Desktop app supports macOS and Windows and turns the feature on with a toggle in Settings. The CLI supports macOS only (version 14 or later), and you enable the built-in `computer-use` server in `/mcp`. Auto-unhide, the restoring of apps hidden while Claude works, is an optional toggle in Desktop and always on in the CLI. The feature is in public beta for Team and Enterprise plans.